**Continuing a Desktop SSH session after Claude loses the earlier conversation**

Sometimes Claude, working over SSH in the Claude Code Desktop app, no longer holds what was said earlier in the session. Clicking a button is optional in that situation, because sending the next message begins a fresh start on its own. The explicit control for the same action is labeled **Start fresh**. The app signals this state with the text `Claude no longer has the earlier messages`.